**Since enabling a beta, my logs show `stop_details` filled in on plain `end_turn` responses. It used to be null. Bug?**

If the beta is Resumable Messages, that's expected. On a Claude Messages API request that enables Resumable Messages, every response includes `stop_details`, and the object's `type` repeats the value of `stop_reason`.

What you remember is the behavior without that beta. There, `stop_details` is populated only when `stop_reason` is `refusal`, where it identifies the policy category that triggered the decline. For all other stop reasons it is `null`, as in this fragment of an ordinary response:

```json
{
  "stop_reason": "end_turn",
  "stop_sequence": null,
  "stop_details": null
}
```

Any log rule that treats a non-null `stop_details` as a refusal should test `stop_reason` instead.